**Q: An older pattern in our codebase returns "job started" as the tool result. Can we now attach the output to that call later using async tools?**

Only if that first result has the right `status`. On the Claude Messages API, a call becomes async when its first `tool_result` carries `status: "running"`. A first result without `status` is final no matter what its text says, and the call accepts no late results afterward. `completed` and `failed` don't make a call async either. Change the code to send this:

```json
{ "type": "tool_result", "tool_use_id": "toolu_01", "status": "running", "content": "Job 42 is still running." }
```

Requests containing a running or late result also need the `wait_20261101` entry in `tools`.